Reviewing a scenario memo goes faster when it already reads like your own work and when the shaky parts are marked. Claude picks up structure and voice from a sample you admire, so place one among the files in its working folder. To learn which parts deserve attention first, include "flag anything you're not confident about" in your forecasting request.